**I heard the Anthropic Terraform provider scrubs secrets from its debug logs. So I can paste the whole log into a ticket without reading it?**

Read it first, because the redaction has limits. When you log with `TF_LOG_PROVIDER=DEBUG`, the Anthropic Terraform provider redacts two things in the logged API requests and responses: its own credentials, and every field that the schema marks as sensitive.

A secret can still turn up in other places. It might sit in a field that isn't marked sensitive, or appear inside an error message. Go through the log, check for such values, and remove any you find before sharing it.